The Desktop Extension Allowlist is a setting for Claude Team and Enterprise organizations that restricts which desktop extensions users can access. Organization Owners find its toggle, labeled "Allowlist", by navigating to Admin settings > Connectors and clicking the "Desktop" tab at the top. Its state determines whether an extension such as 10x Genomics has to be added for the team before members can install it.